**Branching under preserved thinking**

A branch is a copy of a Claude API conversation that continues differently from some fork point. On models with preserved thinking, such as Claude Sonnet 5.5, a thinking block is valid only with the system prompt, tools and earlier messages that produced it. A branch therefore keeps its thinking on one condition: everything up to the fork is replayed unchanged. No mechanism carries reasoning into a new conversation, so a new conversation built any other way begins from a summary.